# Timeline: the fictional incident INC-2045 in oncall-kit

Anthropic's `oncall-kit` repository on GitHub contains a file at `test-fixtures/corpus/threads/INC-2045.md`. Its heading reads "INC-2045 — 2026-06-03 (FICTIONAL — test fixture)", so the incident, its date and its responder, Dan Kovac, are all made up. The file is written as a chat thread about one alert, and it runs in this order:

1. **08:31 on 2026-06-03.** A bot named `alerts-bot` announces that the `cert-expiry` alert is firing and points readers to #ci-alerts.
2. **Pickup.** Dan Kovac replies that he is on it.
3. **First guess.** He checks the alert against the patterns his team usually sees and rules them all out: "first guess: one of our usual four? — no, none match; going first-principles."
4. **Investigation.** After poking around, he repeats that this one did not match the usual patterns.
5. **Root cause.** He names it as a "cert expiry warning on internal CI dashboard."
6. **Fix.** He rotates the certificate.
7. **+18m.** Metrics are back to baseline, and he resolves the incident.

The turning point is step 3. Because none of the team's four familiar incident patterns fits the `cert-expiry` alert, the fictional responder cannot lean on a known pattern and works out the diagnosis from first principles.

The repository that holds this fixture is the On-Call Kit, which puts Claude in a team's incident channel. When an alert fires, Claude investigates and posts a first-pass diagnosis with a link behind every claim, and a human decides what to do. The kit is a reference implementation that is not maintained and does not accept contributions.